Enabling WSL sessions in Claude Desktop on an organization-managed Windows device requires neither deleting `C:\Program Files\ClaudeCode\managed-settings.json` nor relaunching the app. The file can remain, and the change takes effect at the next WSL session because the policy is checked at each session start. What matters is the registry location: Claude Code's managed settings use the `ClaudeCode` key, while this switch uses Desktop's separate key, `HKLM\SOFTWARE\Policies\Claude`. There, on Claude Desktop v1.19367.0 or later, the value set to `false` is `disableWslSessions`.